In a patent search company's database, the claude.ai project ID column is marked unique per client and never updated. Several teams have announced that they'll upgrade their older, chat-bundling projects soon.

The schema needs room for a second ID. When a classic project is upgraded to the new projects experience, new work runs in the upgraded project, and that project has an ID of its own. This matters for Claude Enterprise project tags (Admin API in beta for eligible organizations), because a project's tags count only for usage inside that project.

Classic IDs start with `claude_proj_`, and IDs in the new projects experience start with `chan_`. After an upgrade, the system should record the new ID, read its tags with the Python SDK's `client.beta.organization.apps.projects.tags.retrieve`, and set the client code with `client.beta.organization.apps.projects.tags.update` if it is missing. A tag counts only from the time it is set, so this step belongs before work starts in the upgraded project.